"In some cases we saw 3X the output from early adopters, and we wanted that same outcome for every engineer," said Wain Kellum, CEO of the digital asset management company Canto, in Anthropic's customer story on Canto's use of Claude. Engineering had adopted first, but tool use and output varied widely across the global team. To measure productivity and let managers coach each team on skills and agents, Canto's engineering leaders introduced an impact score metric.